An administrator can have Claude Code run hooks from managed settings and from plugins while silencing the ones developers write. The silenced set covers hooks in user, project, and local `settings.json`, plus hooks declared in the frontmatter of personal and project skills, custom commands, and agents, including those in `--add-dir` directories. Hooks from skills-directory plugins (plugin folders under `~/.claude/skills/` or `.claude/skills/`) don't count among the plugin hooks that survive. The managed setting for this is `strictPluginOnlyCustomization`:

```json
{ "strictPluginOnlyCustomization": ["hooks"] }
```